**Worked example: matching an organiser's tasks to Ticket Tailor plugin tools**

An event organiser has added the Ticket Tailor plugin to Claude from the Claude marketplace. The plugin supplies tools for interacting with a Ticket Tailor box office account, and its listing says that it reaches nearly every aspect of event ticketing: creating events, issuing tickets, and managing orders, discounts, products and more. This example pairs some tasks with the listed tools whose names match them.

*Setting up a series.* The organiser wants a new event series. The matching tool is `event_series_create`. To look at series afterwards, two tools are listed, `event_series_get` and `event_series_by_id_get`. If the series is no longer wanted, the matching name is `event_series_delete`.

*Looking up an event.* For an event, as distinct from a series, the listing offers `event_by_id_get`.

*Adding a discount.* The organiser next wants a discount, which corresponds to `discount_create`. Changing it later corresponds to `discount_update`, and removing it to `discount_delete`.

*Reviewing discounts.* Two get tools cover discounts. One is `discount_by_id_get`, with the singular noun and `by_id` in its name. The other is `discounts_get`, with the plural noun.

In total the example draws on ten tools: four for event series, one for events and five for discounts. Creating a series illustrates the event creation that the listing mentions, and the five discount tools illustrate its claim about managing discounts.